**Someone told me I can test the Computer Toolset Quickstart's driver without an API key. True?**

True. The `exercise` script in anthropics/claude-quickstarts drives the computer toolset with no model and no API key:

```bash
python exercise.py        # Python
npm run exercise          # TypeScript
```

It connects the driver to your VNC server, sends the calls a model would send through the entry point the tool runner uses, and prints each `tool_result` as the model would see it, with the screenshot's bytes elided. Six calls are answered: `screenshot`, a `left_click` at the screen's centre, `type`, `key`, `wait` and a second `screenshot`. Two are refused with `is_error`: a `left_click` one pixel off the screen, and `zoom`, which the example driver leaves out. If any call comes back differently, the script exits non-zero.